Two scripts in Pavel's film-archive project use Claude Haiku 4.5 on the Claude API with copied settings, in which the reasoning allowance is larger than the output limit. The metadata agent, which calls search tools, runs fine. The simple caption writer returns a 400 error.

The difference is interleaving. In extended thinking (deprecated), `budget_tokens` must normally be less than `max_tokens`, and an equal or larger value is rejected. The metadata agent sends the `interleaved-thinking-2025-05-14` beta, so Claude Haiku 4.5 thinks between tool calls. In that mode a single budget spans every thinking block of one assistant turn, which is why it may be larger than `max_tokens`. Its ceiling becomes the model's context window, and a value above that returns a 400 error.

The caption writer doesn't interleave, so Pavel lowers its `budget_tokens` below `max_tokens`.